**I added an agent to the subagents list on my `anthropic_beta_agent`. I assume workflow runs can use it as a predefined agent too?**

That assumption is mistaken. Under `multiagent.multiagent_20261001` in the Anthropic Terraform provider's `anthropic_beta_agent` resource, `subagents.enabled.predefined_agents` and `workflows.enabled.predefined_agents` are separate lists. The first names agents that the agent can spawn as session threads, and the second names agents that a workflow run's plan can use. An agent in one list is not added to the other, in either direction. To have it in both roles, list it twice, as with this `researcher` agent resource:

```terraform
multiagent = {
  multiagent_20261001 = {
    subagents = {
      enabled = {
        predefined_agents = [{ agent = { id = anthropic_beta_agent.researcher.id } }]
      }
    }
    workflows = {
      enabled = {
        predefined_agents = [{ agent = { id = anthropic_beta_agent.researcher.id } }]
      }
    }
  }
}
```